A school district's technician is filling in the Microsoft connection for teachers and stops at an optional field about sign-in permissions. He wants to know what happens if he leaves it empty.

He is configuring the bundled Microsoft 365 connector in Claude Desktop on 3P (third-party), a `managedMcpServers` entry with `server` set to `microsoft365`. The field is `scope`, a string that sets what the server may request when a user signs in. If `scope` is blank, the server requests Desktop's default set of read scopes.

Teachers only need Claude to read their content, so he can leave it out and supply the required fields:

```json
{
  "name": "school-m365",
  "server": "microsoft365",
  "tenantId": "<tenant ID>",
  "clientId": "<client ID>"
}
```

If he later wants a different set of permissions at sign-in, `scope` is where he states them.